Someone connecting Claude to a code-exploration service may ask whether its tools will modify the code. For one Claude Marketplace plugin, which finds symbol definitions, inspects callers and callees, and investigates the likely impact of changes in indexed repositories, the listing says its tools make no edits to source files. That plugin is Graphify.